Elena, a consultant preparing a client demo of a news-answering Claude chatbot, wants to know how much data she is about to pull before she adds more download links to her notebook.

The Claude Cookbook tutorial "How to build a RAG system using Claude and MongoDB" (March 6, 2024) gives the figure: each Parquet file of the tech-news-embeddings dataset on Hugging Face represents approximately 45,000 data points. The Python notebook does not load the whole dataset. It groups a subset into a single pandas DataFrame and assigns it to the variable `combined_df`. As published, only the link to `0000.parquet` is active, and the links for `0001.parquet` through `0005.parquet` are commented out, to be uncommented for more data. The notebook later trims `combined_df` to 500 documents because of the VoyageAI API rate limit, so one file already exceeds what Elena's demo would use.